**`File has NUL bytes in its first 8 KB` and `File is UTF-16 big-endian (it starts FE FF), which these tools cannot write`**

These two Claude Code messages concern the bytes inside a file that Claude is trying to change. The first reports NUL bytes within the opening 8 KB. The second reports UTF-16 big-endian encoding, recognized by the starting bytes FE FF. Both have the same fix: ask Claude to make the change with a shell command that keeps the file's encoding.